"The Claude Cowork product guide" is a practical guide that Anthropic announced in an article dated June 5, 2026. It explains how to get started with Claude Cowork, Anthropic's knowledge work agent that runs in the Claude desktop app. Anthropic says the guide shares the workflows, habits and plugins that turn a user's ideas into polished deliverables.